# What admin consent approves for the remote Microsoft 365 connector

Before Claude Desktop on 3P can use the remote Microsoft 365 connector, a tenant administrator consents once to Anthropic's multi-tenant connector app. The administrator opens `https://login.microsoftonline.com/YOUR_TENANT_ID/adminconsent?client_id=07c030f6-5743-41b7-ba00-0a6e85f37c17`, substituting the Directory (tenant) ID shown in **Entra admin center → Overview**. The `client_id` value identifies the connector app; FedRAMP and GovCloud deployments get a different one from their Anthropic representative. Consent produces a service principal in the tenant and involves no exchange of secrets.

The consent screen lists the delegated Microsoft Graph permissions, also called scopes, that the connector requests. The read permissions include these:

| Data | Scopes |
| - | - |
| The signed-in user's profile | `User.Read` |
| Mail in the user's and shared mailboxes | `Mail.Read`, `Mail.Read.Shared` |
| Events in the user's and shared calendars | `Calendars.Read`, `Calendars.Read.Shared` |
| OneDrive and SharePoint files the user can access | `Files.Read.All` |
| SharePoint site content the user can access | `Sites.Read.All` |
| Teams chat messages the user can access | `Chat.Read`, `ChatMessage.Read` |

The list also contains `offline_access`, which lets the desktop refresh its token without prompting the user again.

Write permissions, such as `Mail.Send` and `Files.ReadWrite.All`, appear on the same screen. Selecting **Accept** approves the whole list for every user in the tenant, and as a result write actions become available to every remote connector user. An administrator who wants a read-only connector, or who wants write actions for specific users only, follows a fixed order: accept the list, revoke the write scopes, and only then deploy the Claude Desktop configuration.